An associate assembling meeting prep compares an answer from CAISey, CAIS's assistant, with what Claude returned. A sentence saying the information is not advice was left out, while the word "estimated" beside the total was kept. She wants to know which remarks are meant to carry over.

Anthropic's Claude for Financial Advisors plugin draws the line in `providers/cais/ask-caisey.md`. A line about how the information may be used, such as that it is for the advisor's evaluation or is not advice, is not a field and goes nowhere in what the read returns. A figure's own qualifiers are treated differently: that a total is an estimate, or a value's as-of date, stays with the figure. So a household total that CAISey marks as an estimate with an as-of date is returned with both, and the general usage line is dropped.